**`${user_config.KEY}` in plugin shell commands**

`${user_config.KEY}` is how a Claude Code plugin references one of its plugin options. From v2.1.207, when a plugin hook, a monitor, or an MCP `headersHelper` command references it and the substituted string would go to a shell, Claude Code refuses to start that component. A configured value containing `$(...)`, backticks, or `;` would execute as code in the shell. Because the check inspects the command template, the error shows up even before any value is configured. This shell-form hook command triggers it:

```text
./scripts/notify.sh ${user_config.webhook_url}
```